**Q: Anything change in Claude Code's `/claude-api` skill for Datadog tracing or for installing `ant`?**

Claude Code 2.1.314 updated the `/claude-api` skill in both places. Its Datadog setup for API tracing now sends this header, as the Console does:

```
dd-llmobs-enabled: true
```

The skill's install instructions for `ant` also changed: they drop the macOS `xattr` step, which was outdated. If you follow the skill's instructions from version 2.1.314, you will see the `dd-llmobs-enabled: true` header included in the Datadog setup, and you will not be told to run `xattr` when installing `ant` on macOS.